Rosalind directs a small food bank and has never hired anyone without help from a board member. This spring she has to fill a role on her own, and she wants to see an example of the whole path, from announcing the opening to helping the new person settle in, before she starts.

Claude Academy has a tutorial that fits: "Hire and onboard a new team member with Claude," part of Claude for Nonprofits in Action. It uses Claude Cowork and runs from the open role through the new team member's first 90 days. Rosalind can see Claude build the job post, interview guide and screening rubric, then plan the first 90 days once the hire is made. The example role is a development associate, so she would substitute her own opening when she tries the same steps in Claude Cowork.